tiktok-ads-account-audit is one of the 11 read-only agent skills in TikTok Ads Optimizer - Automations.app, a plugin in the Claude marketplace. Its listed job has two parts: audit TikTok campaign performance, and isolate bottlenecks. The description names four kinds of bottleneck that the skill separates: measurement, delivery, creative and conversion.